Every root cause named in the workshop agent's postmortem has to be backed by the evidence that proves it and by an account of what was ruled out. It also gets a timeline, with times in UTC, and a description of the fix. This per-cause requirement is one of the content rules of postmortem-report, the skill for writing postmortem PDFs in Anthropic's "Ship Your First Managed Agent" workshop.